**`retrieve`, `update` and `delete` on `client.beta.memory_stores.memories`**

These three beta methods of the Anthropic Python SDK act on one memory at /v1/memory_stores/{memory_store_id}/memories/{memory_id}. `retrieve` uses GET, `update` uses POST and `delete` uses DELETE. They share the signature `(memory_id, *, memory_store_id, **params)`, in which `memory_store_id` is keyword-only and `**params` stands for further keyword arguments. `retrieve` and `update` return a `BetaManagedAgentsMemory`, and `delete` returns a `BetaManagedAgentsDeletedMemory`.

```python
# client is an SDK client
memories = client.beta.memory_stores.memories
memories.retrieve(memory_id, memory_store_id=memory_store_id, **params)
memories.update(memory_id, memory_store_id=memory_store_id, **params)
memories.delete(memory_id, memory_store_id=memory_store_id, **params)
```